**Microphone input and audio quality in a production voice assistant**

Microphone Input and Audio Quality are two of the production challenges that the Claude Cookbook names for a voice assistant built with Claude and ElevenLabs. Microphone Input covers real-time recording from the microphone, with proper handling of audio formats and sample rates. Audio Quality covers converting between audio formats such as PCM and WAV while avoiding artifacts from encoding. Both go beyond the basic streaming of text and speech.